**Which models support client-side fallback on the Claude API and Google Cloud?**

*We call the Claude API directly and are adding Google Cloud. Do the supported models differ?*

They match. Client-side fallback, the SDK middleware that retries a refused Messages API request on the next model you list, is in beta for the same twelve models on the Claude API, Claude Models on Google Cloud (Anthropic managed), Claude Models on Google Cloud (Google managed), and Microsoft Foundry (hosted on Anthropic):

- Claude Fable 5.2, Fable 5.1, and Fable 5
- Claude Mythos 5.2, Mythos 5.1, and Mythos 5
- Claude Opus 5.6, Opus 5.5, and Opus 5
- Claude Sonnet 5.6 and Sonnet 5.5
- Claude Haiku 5.5

The Amazon platforms and Microsoft Foundry (hosted on Azure) have their own, shorter lists.